Every night, a script of Dana's asks an agent to summarize the open TODOs in her repository. The job only reads and searches files, and she doesn't want those calls waiting on approval.

The Claude Agent SDK handles this with `allowedTools` in TypeScript, or `allowed_tools` in Python. The option controls which tool calls are pre-approved, so Dana lists the three tools the job relies on:

```typescript
import { query } from "@anthropic-ai/claude-agent-sdk";

for await (const message of query({
  prompt: "Summarize the open TODOs in this repo",
  options: {
    allowedTools: ["Read", "Glob", "Grep"],
    cwd: "/path/to/repo",
  },
})) {
  if (message.type === "result" && message.subtype === "success" && !message.is_error) {
    console.log(message.result);
  }
}
```

She should not read the list as a restriction. Tools outside it stay available to the agent; they are simply not pre-approved by this option.